An empty `main.rs` is all that exists so far of a college radio station's song-request sorter. The volunteer writing it wants Claude to answer in a fixed JSON shape and needs to know what goes at the top of the file.

A program that sends a raw JSON schema to Claude's structured outputs through the Rust SDK needs two `use` statements. From `anthropic` come `Client` and five types under `types::messages`: `JsonOutputFormat`, `MessageCreateParams`, `MessageParam`, `Model` and `OutputConfig`. From `serde_json` come `json`, the macro for writing the schema, and `Value`, which holds the parsed reply.

```rust
use anthropic::{
    Client,
    types::messages::{JsonOutputFormat, MessageCreateParams, MessageParam, Model, OutputConfig},
};
use serde_json::{Value, json};

#[tokio::main]
async fn main() -> anthropic::Result<()> {
    let client = Client::from_env()?;
    // build the format and params, then send the request
    Ok(())
}
```

The `#[tokio::main]` attribute lets `main` be async, and returning `anthropic::Result<()>` lets the SDK calls use `?`.